**Why your own token doesn't expand Claude Tag's Actions access**

An admin who wants Claude to perform a GitHub Actions operation it's refused in a channel might register `api.github.com` as a custom connector and supply their own token. In Claude Tag, that has no effect on what Claude may do with Actions. The permission set is fixed, and it belongs to the identity behind Claude's GitHub requests in the channel. That identity is always the Claude GitHub App, whatever token the custom connector holds.